Picture an application that executes the same agent many times on Claude Managed Agents (beta). It creates the agent one time, keeps the ID, and refers to that ID from then on, with a session for every run. The choice of `model`, the `system` prompt, and the `tools` are all defined on that agent, since a session never holds them. This arrangement is mandatory, and its name is Agent (once) → Session (every run).